The iOS architecture guide in the Meeting SDK skill of the Zoom plugin lays out a model of four layers for an iOS app built on the Zoom Meeting SDK. The Zoom plugin is a partner-built Claude plugin kept in Anthropic's knowledge-work-plugins repository on GitHub. Its four layers, in the order listed, are a UIKit/SwiftUI app layer, a meeting orchestration layer, an SDK adapter layer, and a backend signature/token service.